Priya prints wedding invitations, and this morning a customer left two stars on her Etsy shop over something she believes was not her fault. She is angry and worries that anything she types now will make it worse.

For this case the Review Replies for Etsy plugin in the Claude marketplace has a skill called handle-bad-review. Its description says it answers a negative or unfair Etsy review calmly, and it produces two pieces: a public reply and a private message to the buyer. The skill is meant for when a seller got a 1, 2 or 3 star review or is upset about a review, and Priya's morning fits both conditions. She can tell Claude about the two-star review and ask for help answering it, and handle-bad-review covers the calm public reply and the separate private note.